Maintaining a good observability and service management posture is one goal named on a Claude marketplace listing, and the stated means is agentic loops run from Claude. The wording reads: "Run agentic loops to ensure you continue to maintain good observability and service management posture." That claim is made for the Datadog connector, the integration that works with Datadog telemetry.